**Question:** I just heard about Claude from a coworker. What do people actually use it for?

**Answer:** Claude, the AI model from Anthropic, covers a wide spread of everyday tasks. You can use it to write, to learn something new, to summarize text, and to code. It also works as a partner for debating or brainstorming, translates between languages, and analyzes images. A single person might draft an email with Claude, ask it to explain a Python library, have it condense a long article, and get help reading a chart. If your need fits one of those seven areas (writing, learning, summarizing, coding, debate and brainstorming, translation, image analysis), Claude is a reasonable place to start.